# An Owner's guide to MCP tunnel CA replacement requests in Claude Enterprise

Operators run the commands that replace an MCP tunnel's certificate authority (CA), but several steps need an Owner or Primary Owner in claude.ai. The tunnel's page opens from **Organization settings > Tunnels** at https://claude.ai/admin-settings/tunnels.

## "Is there room for a new CA?"

Count what **Certificates** lists as unrevoked, expired entries included, against the limit of two. Tell the operator not to delete a setup-created stored CA until a place is free. With two listed, take the first description that fits:

1. The operator is midway through a replacement, and the setup component did not halt at the two-certificate limit. Free nothing; the operator carries on with the old fingerprint already recorded.
2. Each CA serves a different cluster or Docker Compose first host. One install has to be removed.
3. Neither fits. Revoke a certificate that is unused.

An operator whose setup run did halt at the limit shouldn't restart the procedure. Once room exists, they pick up at **Run setup**, still using the recorded old fingerprint.

## "Can I have a setup token?"

For a CA that setup created, create the token for this tunnel under **Setup tokens**. The request should arrive after the operator has recorded the old fingerprint and before they delete the stored CA, which setup would otherwise keep. Setup, verification and serving the new certificate come next.

## "The old CA is already revoked"

The usual procedure for what was supplied still applies, with three differences. If a connect token leaked, its replacement is deployed first. There is no old CA left to revoke, so that step is skipped. A setup token that the procedure used must still be revoked by you, and on Helm the `tunnel-setup` Secret is deleted.